**Zero scores with different causes**

Three attempts in an eval of a Claude-powered app can each score zero for unrelated reasons: the model declined on safety grounds, the harness killed the run, or the model could not do the task. Only the last reflects capability. Averaging them into one figure hides the difference, so zeros from refusals and zeros from capability misses get separate reporting. This depends on tagging every attempt as refusal, harness-or-serving error, timeout or genuine failure, a tag called its failure class.